**From what I understood, instructions for Claude Tag always have to live in a Bundle, even when they're for a single workspace. True? Also, we manage everything else in Terraform.**

No. A Bundle is a named set of access, such as repositories and connectors, and instructions are an optional part of it. When the goal is to give instructions to one Slack workspace or one channel, change the Claude Tag settings of that workspace or channel. Those instructions are separate from any Bundle's, whose text is shared by every place where the Bundle is attached.

On your second point, teams that already use Terraform can manage Claude Tag with Terraform. Keep in mind that the Claude Tag API is a beta feature for Claude Enterprise organizations only.